A sales operations specialist wants a script that shows which groups of people to phone already exist in Zoom, and then adds a new group for next month's campaign.

In the Zoom Auto Dialer API, such a group is a call list, and both jobs use one path with different HTTP methods. The Auto Dialer reference in the Zoom plugin for Claude (repository anthropics/knowledge-work-plugins) lists them under the Call List Management tag:

```
GET  /dialer/call-lists
POST /dialer/call-lists
```

GET is List Call Lists, operation ID `ListCallLists`. POST is Create Call List, operation ID `CreateCallList`. Both are sent to the base URL `https://api.zoom.us/v2`. Her script calls GET first and POST second. Because scopes in this API are defined per operation, she checks the exact scopes for each on its Zoom API Hub operation page before implementing.